# Questions and Answers: What the incident.io Plugin for Claude Includes

**Which skills come with the plugin?**
The marketplace listing for the incident.io plugin shows `architecture`, `architecture-author`, `catalog`, `doctor`, `extensions` and `incidents`.

**Does it include anything that runs when a session begins?**
Yes. Alongside the skills there is a hook named `SessionStart`, and it runs when a session starts.

**What does the `catalog` skill cover?**
It covers the organisation's catalog in incident.io. That catalog is made of types and entries, among them services, teams, components, customers and users, plus whatever else it models. The attributes of these and the references that link them also fall within the skill's scope.

**How can a team check whether its incident.io setup is healthy?**
The `doctor` skill is meant for that question. It reviews the incident.io agent estate, which means the organisation's plugins, skills and connections, and reports what to fix.

**Will `doctor` make the repairs that it recommends?**
No. The skill says what to fix and stops there, without fixing anything itself.

**How do `catalog` and `doctor` differ?**
They look at different things. The `catalog` skill concerns what an organisation models in incident.io, such as its services and teams and the references between them. The `doctor` skill concerns the health of the plugins, skills and connections in the agent estate.